The Meeting SDK Electron authentication pattern in the Zoom plugin, a partner-built Claude plugin in Anthropic's knowledge-work-plugins GitHub repository, lists token renewal among its guardrails. Its wording is "Refresh token on expiry windows." The token in question is the Meeting SDK JWT (JSON Web Token), which the backend generates as a short-lived credential and returns to the authenticated Electron client session.